Lin facilitates a Model Context Protocol (MCP) discussion group where engineers compare needs around a shared topic. A newcomer insists on a vote so the outcome will be "official," and Lin is unsure whether the group can do that.

Hers is an Interest Group, and SEP-2149 (MCP Group Governance and Charter Template, Final, created 2025-01-15) describes how these run. They primarily have Observers, Participants and Facilitators, typically work by rough consensus, and do not make binding decisions. What they produce is recommendations, problem statements and use cases.

If the work warrants formal decision-making, an Interest Group may adopt the WG Member tier, the level for sustained contributors with demonstrated expertise, though it is not required to. A group that adopts it may use the Working Group process (lazy consensus, then formal vote, then escalation) for internal decisions. Otherwise, Lin gauges rough agreement and writes up a recommendation.